**Q: So once I install the Commercial Counsel plugin, the renewal tracker automatically covers every contract we've ever signed?**

No. In the Commercial Counsel plugin of Anthropic's claude-for-legal repository, renewal tracking only knows about contracts that were reviewed through the plugin or bulk-loaded from your contract lifecycle management (CLM) system. Contracts signed before you installed the plugin need a one-time scan. For the contracts it does know about, run:

```
/commercial-legal:renewal-tracker
```

The command outputs everything with a cancel-by deadline in the next 90 days, grouped by urgency. An older agreement that was never scanned, reviewed or loaded will not be part of that list.